**Controlling or extending what users spend on artifacts**

When someone making Claude artifacts runs into a session or weekly limit, they're on a seat, as on Team and seat-based Enterprise plans, and an admin can purchase usage credits for them. Where artifact work is instead charged at standard API rates against the organization's consumption, and capped by spend limits at the organization, group, and per-user level, the organization is on a usage-based Enterprise plan.